**Q: What should my Claude Fable 5.1 coding agent do with old bugs it stumbles on, or with a vague ticket? I want small diffs.**

Spell out both cases in the prompt. This wording keeps Claude Fable 5.1 in scope:

```text
If, while working or testing, you find a pre-existing bug, a performance concern, or behavior the task doesn't mention, don't fix, optimize or extend it in this change unless the requested behavior cannot work without it; report it as a follow-up in your summary. Where the task is ambiguous, implement the reading its wording and the surrounding code most directly support, state that assumption in your summary, and don't build for the other readings as well.
```

Side discoveries then belong in the summary as follow-ups, unless your feature depends on fixing them. A vague ticket gets one implementation and a stated assumption.